The `connector_name` filter on the Claude API's beta Get Connector Usage endpoint (`GET /v1/organizations/analytics/connectors`; Claude Enterprise plan, `read:analytics` scope) matches case-insensitively. A display name such as 'GitHub MCP' also matches its normalized stored form, 'github'. Some rows hold an opaque connector id in `connector_name` instead of a readable name; for those rows, the filter also matches the human-readable `connector_display_name`.

```
GET /v1/organizations/analytics/connectors?date=2026-03-02&filter[]=connector_name:github
```